`task_budget.remaining` should not be decremented by a client that also resends the full conversation history on each request. Doing both hands Claude an under-reported budget: the countdown falls faster than it should, and a model such as claude-sonnet-5-5 finishes before the budget actually requires. The field holds the budget remainder carried over from a prior request in task budgets, a Claude API beta (header `task-budgets-2026-03-13`). The recommended practice is a generous budget, with the model left to self-regulate against its countdown instead of the client mirroring it.